Two brothers run the software for a chain of veterinary clinics. One maintains the appointment site in PHP, and the other maintains the front-desk application in C#. Each wants Claude to draft visit summaries, and each has started writing his own HTTP wrapper for the Claude API.

Anthropic has released a client SDK, meaning a library for calling the Claude API from a given language, for both of their languages:

- The PHP SDK launched in beta on August 27, 2025. Its GitHub repository is `anthropics/anthropic-sdk-php`.
- The C# SDK launched in beta on September 8, 2025. Its GitHub repository is `anthropics/anthropic-sdk-csharp`.

The appointment site can build on the PHP SDK and the front-desk application on the C# SDK, in place of two handwritten wrappers. Both libraries carried the beta label at those launches, with PHP arriving first.